Going from a disease such as hypercholesterolemia to a shortlist of drug candidates, ranked by predicted binding and ADMET tradeoffs, takes several resources. OpenTargets supplies disease-target associations through its API, RCSB PDB supplies protein structures, and ChEMBL, a database of bioactive molecules, supplies compound data for analyzing molecular interactions. Integrated ML models predict binding affinities, and the last step is generating research hypotheses for therapeutic development. A researcher can ask Claude to run this target-to-candidate workflow with ToolUniverse, a desktop extension in the Claude Desktop App.